**Where does a Claude-based fraud check at checkout fall?**

A fraud check is a typical non-promptable offering. Claude Platform classifies offerings built on Claude as either promptable or non-promptable, looking at what end customers can do. In the typical fraud check, the end customer makes a purchase, and the result is "Approved" or "declined."

The reason for the classification is that both the instructions and the output are limited. The customer's action is a purchase, and only two results can come back. Other non-promptable examples rest on one of those limits: a meeting recap has limited instructions, and travel search has limited output. The fraud check has both. Confirm that your product works this way before adopting the classification.